One million tokens of input plus one million tokens of output comes to $60 at base rates on Claude Mythos 5.1: $10 for the input and $50 for the output. A verified organization can halve both parts of that bill, bringing the same volume to $5 and $25, by submitting the work through the Batch API, which takes 50% off input and output.